An IT administrator at a marketing agency is cataloguing what a new integration can do before the sales team adopts it. He has noted the record, search, email and chart tools of the Day AI Connector, which gives Claude direct access to customer data in the Day AI CRM. He wants to know what remains on the list.

Six further tools appear in Day AI's listing in the Claude marketplace. Three are named for actions and the assistant: `create_action`, `get_assistant_actions` and `update_assistant`. The other three are `open_sidebar`, `get_share_url` and `dismiss_objects`. The listing presents all of these by name only, in the same Tools list as the rest, so his catalogue can record each exact identifier as part of the Day AI Connector.